# Reference: renamed and removed message methods in the Claude Java SDK v3

The Java SDK v3 sends API version `2026-10-21`. Its `MessageParam` is a union of `UserMessageParam`, `AssistantMessageParam`, and `SystemMessageParam`, and the beta classes carry the same names with a `Beta` prefix.

## Removed

`MessageParam.builder()` and `toBuilder()` no longer exist. The replacements are `ofUser`, `ofAssistant`, and `ofSystem`, for example `MessageParam.ofUser("Hello, Claude")`.

## Renamed on request builders

Methods that add a message from a list of content blocks have new names. The change covers the builders of `MessageCreateParams`, `StructuredMessageCreateParams`, `MessageCountTokensParams`, and `BatchCreateParams.Request.Params`.

| v2 | v2 beta | v3 |
| --- | --- | --- |
| `addUserMessageOfBlockParams` | `addUserMessageOfBetaContentBlockParams` | `addUserMessageOfContentBlockParams` |
| `addAssistantMessageOfBlockParams` | `addAssistantMessageOfBetaContentBlockParams` | `addAssistantMessageOfContentBlockParams` |
| `addSystemMessageOfBlockParams` | `addSystemMessageOfBetaContentBlockParams` | `addSystemMessageOfBlocks` |

The system method breaks the pattern, so a single find-and-replace across all three produces the wrong name for it.

## Renamed on the content class

The nested `MessageParam.Content` class has become the top-level `MessageContentParam`. In five of its names, the fragment `BlockParams` (`BetaContentBlockParams` in beta) turns into `ContentBlockParams`: `ofBlockParams`, `blockParams()`, `isBlockParams()`, `asBlockParams()`, and the visitor method `visitBlockParams`. A call to `isBlockParams()` is thus written `isContentBlockParams()` in v3.

## Unchanged

You can leave these calls as they are:

* `addUserMessage`, `addAssistantMessage`, and `addSystemMessage` when the argument is a `String`
* `addMessage` when the argument is a `Message` or a `MessageParam`
* `Message.toParam()`

Requests carry the same JSON as in v2, with one difference: a beta system message places `role` ahead of `content`.